**A number in Claude's workbook doesn't match my spreadsheet**

*I'm new to this. I gave Claude our hiring pipeline file and got back a signal audit workbook. When I counted the rows myself, one success rate came out different from Claude's. Should I throw the workbook out and start a new chat?*

There's no need to start over. Tell Claude which number is off. The signal audit is the tab showing which interview criteria predict success, and when your hand count from the raw export rows disagrees with one of its figures, Claude rebuilds the calculation and shows its work. Be specific about the figure, for example: "The success rate for the technical assessment doesn't match my count from the export." Raising the mismatch belongs before any change to a screening step that rests on the audit.